**Migration note: turning a Claude sign-in link into a form submission**

An application that uses Claude Platform OAuth, a prerelease Beta Service that can change and might not be suitable for production use, began with the standard link button. Its back end now accepts only `POST` on the route that starts the sign-in, so the markup has to change.

Before:

```html
<a class="claude-button" href="/auth/claude">
  <!-- Claude logo svg -->
  Sign up with Claude
</a>
```

After:

```html
<form action="/auth/claude" method="post">
  <button type="submit" class="claude-button">
    <!-- Claude logo svg -->
    Sign up with Claude
  </button>
</form>
```

The comment stands for the inline Claude logo, which is carried over unchanged along with the words. The route moves from the link's `href` to the form's action.

**Styles.** No CSS edit is needed, because the same styles apply to the `<button>`. The `.claude-button` rule still sets `display: inline-flex`, `align-items: center`, `justify-content: center`, `box-sizing: border-box` and `cursor: pointer`, and the logo SVG still has `flex: none`.

**Content Security Policy.** The migration affects one of the three places where the button meets a policy:

1. Form submission is the new concern. If the policy has a `form-action` directive, add `https://auth.claude.com` to it, because the route redirects to that address. A policy without the directive needs no such entry.
2. The logo needs nothing. It lives inside the button element, so no Anthropic host has to be allowed for it.
3. Inline styles are handled as before. A policy that doesn't allow them requires the button's rules to sit in the site's style sheet instead of a `<style>` block.